A developer at a small accounting firm wired one agent to the invoicing service, and it worked. Now there are several agents and several services, and he keeps rewriting login code. His first setup was what Anthropic's April 22, 2026 article on connecting agents with MCP calls direct API calls: the agent either writes code that issues HTTP requests inside a code-execution sandbox, or uses a generic function-calling tool. Anthropic says most teams start here, and that it works fine for one agent talking to one service, or for a few integrations that need no reuse across agent platforms. At scale, the lack of a common layer between agents and services turns each agent–service pair into a bespoke integration, with its own auth handling, tool descriptions and edge cases. Anthropic calls this the M×N integration problem.